Structured outputs, the stable Claude Platform feature that makes a response follow a JSON schema sent with the request, supports seven Opus models:

- `claude-opus-5-6`
- `claude-opus-5-5`
- `claude-opus-5`
- `claude-opus-4-8`
- `claude-opus-4-7`
- `claude-opus-4-6`
- `claude-opus-4-5-20251101`

Among these IDs, only `claude-opus-4-5-20251101` carries a date suffix.